Visibility is the last of the five Claude Enterprise rollout decisions. It settles two things: what the company can measure, and how long data is kept. Its role in the rollout is to show results, since Visibility is how a company measures the outcomes of the other four decisions, namely Structure & Identity, Access, Governance, and Spend.